Ingrid, a QA engineer, can already run and score one test input against her team's Claude prompt. Her current routine is to call that code again and again in a notebook, one cell per input, and gather the outcomes in a spreadsheet afterwards.

In the Claude Academy course "Building with the Claude API", the Python function `run_eval` coordinates the whole evaluation. It receives the dataset of test cases, calls `run_test_case` on each one, and collects every result into a single list:

```python
def run_eval(dataset):
    results = []
    for test_case in dataset:
        result = run_test_case(test_case)
        results.append(result)
    return results
```

Here `run_test_case` is the function that runs one test case through Claude, grades it, and returns a dictionary with the output, the test case and the score. One call to `run_eval` replaces all of Ingrid's notebook cells.